`message.text()` reads Claude's text reply directly from a Messages API response in the Anthropic Rust SDK. The Rust quickstart passes it straight to `println!`, with no loop. The Java, PHP and Ruby quickstarts take another route: each iterates over the content blocks of the message and picks out those that are text.

```rust
let message = client.messages().create(params).await?;

println!("{}", message.text());
```